# Configuration reference for a Python back end that uses Sign in with Claude

Deploying Sign in with Claude (a Beta Service, so settings may change) means supplying a small set of values and packages. No SDK exists for `auth.claude.com`, which is why the back end makes plain HTTP calls and keeps these values itself.

| Item | Value or origin |
|---|---|
| Python packages | `httpx` and `authlib` |
| `AUTH` | `https://auth.claude.com` |
| `CLIENT_ID` | Copied from platform.claude.com after you register the OAuth app, for example `clid_01ABcDeFgHiJkLmNoPqRsTuV`; sent as `client_id` |
| `REDIRECT_URI` | Your callback address, such as `https://app.example.com/claude/callback` |
| `JWT_BEARER` | `urn:ietf:params:oauth:client-assertion-type:jwt-bearer` |
| `CLIENT_ASSERTION_FILE` | Environment variable with the path to the assertion file |

The sign-in app has to be set up first, since the client ID comes from it.

The last two rows serve the client assertion, a short-lived JSON Web Token (JWT) that your identity provider issues. The JWT's `aud` claim must equal the **Expected audience** on the app's **Client authentication** tab. The token goes in the `client_assertion` field, paired with `client_assertion_type`.

`CLIENT_ASSERTION_FILE` names a location, and the JWT lives in the file at that location. The file rotates, so the reader opens it each time it is called:

```python
import os
from pathlib import Path


def client_assertion() -> str:
    return Path(os.environ["CLIENT_ASSERTION_FILE"]).read_text().strip()
```

Two kinds of app configure this part differently. One that holds a client secret sends `client_secret` where the two assertion fields would have gone. A public client has no client assertion, so it omits both fields along with the function above.